A developer building an onboarding dashboard for a retail chain needs to show which permission groups each new hire actually landed in once they said yes to their Claude invitation. The Claude Compliance API supplies this through the `org_user_invite_accepted` activity in the feed at `GET /v1/compliance/activities`. Its `invite_id` field is the tagged ID of the invite that was accepted. Its `rbac_group_ids` field lists the RBAC (role-based access control) groups the user was added to on acceptance, as confirmed by the group service. She should not treat a missing `rbac_group_ids` as proof that the user joined no groups. The field is absent when the invite carried no groups, and it is also absent on rows written before this information was recorded. Both fields are optional and can be null.